`Missing required scopes` is the message of the 403 `permission_error` that the Claude Compliance API returns when a call exceeds the key's scopes. The format is `Missing required scopes. Got: [<scopes the key carries>] Needed one of: [<scopes the endpoint accepts>]`, and delete endpoints write `Needed: [...]` for the last part.

```json
{
  "error": {
    "type": "permission_error",
    "message": "Missing required scopes. Got: ['read:compliance_activities'] Needed one of: ['read:compliance_user_data', 'read:org_audit']"
  }
}
```

Here the key holds only `read:compliance_activities`, while the endpoint accepts either of two other scopes.